`docker`, the container management tool, appears among the development tools in cloud sandboxes of Claude Managed Agents (beta), but its availability is limited. Cloud sandboxes are the isolated Linux containers that run on Anthropic-managed infrastructure for `cloud` environments. The neighboring development tools, `make`, `cmake` and `rg` (ripgrep), carry no such note. The limitation describes `cloud` environments; a self-hosted sandbox has whatever its worker provides.